`permissionExplainerEnabled` was a global config setting in Claude Code, one of the keys kept in `~/.claude.json` rather than in a settings.json file. It was removed in v2.1.257. The same version also removed the `Ctrl+E` command explanation on shell permission prompts, so the key and that feature were dropped together.